Every Friday a release coordinator opens a note on his desktop, copies a long set of instructions and pastes it into Claude Code to get the week's release notes drafted. Two colleagues have asked for the text, and each now keeps a slightly different copy.

A skill in Claude Code replaces this workaround. A skill turns a recurring task into a named command, stored as a `SKILL.md` file under `.claude/skills/` in the repository. It is the right choice when someone repeats the same multi-step prompt regularly and wants it reusable for the whole team. Release notes are one typical case, and pre-commit checks, standup summaries and PR descriptions are others.

He asks Claude Code for one using the pattern `make me a /[name] skill that [steps]`, putting his saved instructions in as the steps. Anyone who clones the repository then shares the same version.